**Switching a PHP call to Claude on Bedrock between regional and global routing**

PHP code that calls Claude Opus 4.6 on Amazon Bedrock's `bedrock-runtime` endpoint differs between the two routing modes only in its `model:` argument. The version below goes through the US regional endpoint (CRIS), and `'global.anthropic.claude-opus-4-6-v1'` would send it through the global endpoint.

```php
<?php

use Anthropic\Bedrock;

$client = Bedrock\Client::fromEnvironment();

$message = $client->messages->create(
    maxTokens: 256,
    messages: [
        ['role' => 'user', 'content' => 'Hello, world']
    ],
    model: 'us.anthropic.claude-opus-4-6-v1',
);
```

Pin the SDK so that it doesn't send API version `2026-10-21`, which this model lacks on Bedrock. In both modes the client comes from the same factory method, `Bedrock\Client::fromEnvironment()`.